`contact_center_flow:write:admin` is a Zoom Contact Center classic OAuth scope with the brief description "flow write". The Zoom plugin's oauth skill in anthropics/knowledge-work-plugins lists six APIs for it: Edit a flow, Import a flow, Publish a flow, Delete a flow, Add flow entry points and Remove flow entry points. Four of them act on a flow itself and two act on its entry points.